Signing an organization's members out everywhere was added to the Anthropic CLI (`ant`) as an API feature on 2026-11-05. Someone who needed that action from `ant` and was still on version 2.6.0, released the day before, had to upgrade, because the support first appeared in version 2.7.0.